At a university, staff from admissions, the library, and finance all want to propose changes to the student portal. A business analyst asks whether each department must build its own place to store proposals, and who controls access.

Under the AI-native SDLC playbook from Anthropic's Claude Academy, proposals are written with Claude as intent.md files, Markdown proto-specs that start development. They go into the intent home, a shared, version-controlled location that the product owner watches.

Creating that home is not a job for the departments, and it is not repeated for each proposal. It is a one-time task for the platform or engineering team. A technical team member stands up the intent home and decides who can write to it. The access decision matters because many contributors come from across the organization, as they do here from admissions, the library, and finance.